Priya runs a small translation agency and describes her Claude agent in Terraform. She wants one particular tool, the one for writing, to have its own rule about whether calls go through automatically or wait for a confirmation.

The Anthropic Terraform provider covers this in its `anthropic_beta_bedrock_agent` resource, a Managed Agents agent on Amazon Bedrock. The `write` tool under `tools.agent_toolset_20260401.configs` has a `permission_policy`, which controls whether tool calls are auto-approved or require confirmation. That policy has three optional nested attributes: `always_allow`, `always_ask` and `auto`.

The schema lists no fields inside any of the three, so Priya has nothing to fill in beyond the choice itself. Inside the `write` configuration she writes the attribute as an empty object:

```terraform
permission_policy = { always_ask = {} }
```